Plus AI MCP, a Claude marketplace plugin for building and editing PowerPoint presentations with Plus AI, exposes seven tools. In alphabetical order, they are:

```
continue_presentation_agent_session
create_presentation
create_presentation_with_agent
get_presentation_agent_session
list_files
open_presentation
upload_file
```

Five of the names refer to presentations, and the other two refer to files.